**Quick check on my Claude API federation issuer for EKS: what should `jwks` be, and how strict is `issuer_url`?**

Set `jwks` to discovery mode, since EKS issuers expose their signing keys on a public JWKS endpoint. As for `issuer_url`, it has to equal the `iss` claim in the cluster's tokens exactly. A Workload Identity Federation (WIF) issuer for EKS has three fields:

```json
{
  "name": "prod-eks-uswest2",
  "issuer_url": "https://oidc.eks.us-west-2.amazonaws.com/id/6FA42E7BFDE8549CB...",
  "jwks": { "type": "discovery" }
}
```

Each EKS cluster has a unique OIDC issuer, which means one registration covers one cluster. A deployment with several clusters needs a separate issuer for each, carrying that cluster's own URL.